Whether an MCP tunnel for Claude Enterprise is new or already deployed changes how you begin routing it through your network's HTTP forward proxy. If nothing is installed yet, handle the forward proxy ahead of the Helm or Docker Compose setup. If the tunnel stack already runs, or an earlier setup attempt failed, gather the files you wrote for it. Helm users need `values.yaml`, while Docker Compose users need both `.env` and `docker-compose.yaml`.